**Q: How do I copy one S3 file into a Managed Agents sandbox on Bedrock, and how big can it be?**

Add an `s3_object` entry to `resources` in the beta Claude Managed Agents Create Session request on Amazon Bedrock (`POST /anthropic/v1/sessions`). It takes `type: "s3_object"`, `mount_path` (the full path of the copied file), `region` and `s3_uri`. The fields `description` and `instructions` are optional.

```json
"resources": [{
  "type": "s3_object",
  "mount_path": "/mnt/workspace/sales.csv",
  "region": "us-east-1",
  "s3_uri": "s3://example-bucket/exports/sales.csv"
}]
```

Each object can be up to 100 MB, and the objects of one session can total up to 250 MB. Here 1 MB means 1,000,000 bytes, so the per-object ceiling is 100,000,000 bytes.